**We have two Azure subscriptions that only our staff use, and both verified but didn't link. One says “Claude usage in this subscription is already linked somewhere else”, the other “This subscription couldn’t be linked”. Same remedy?**

No, Anthropic's Verification Portal expects a different response to each. For “Claude usage in this subscription is already linked somewhere else”, make one more linking attempt, and bring in your account team if the message comes back. For “This subscription couldn’t be linked”, contact the account team directly and include the subscription ID.

In both cases, keep the Azure setup unchanged, because access checked out. The one extra attempt wouldn't apply if your own customers used Claude through your product; then you'd skip relinking and talk to the account team.